Observability in a hosted Claude Agent SDK deployment is based on OTEL export. The deployment can send three kinds of telemetry: traces, metrics, and logs. Their destination is a collector that belongs to the operator of the deployment. This applies when the agent loop runs on the operator's own infrastructure, where the SDK spawns and supervises a `claude` CLI subprocess for each session.